An appliance-repair chatbot sends a long troubleshooting guide with every question, yet its monitoring graph says the input is tiny. The developer suspects that the guide is being dropped. The graph plots only `response.usage.input_tokens`, and the app uses prompt caching, which reuses a repeated prompt prefix.

In a Claude API response, `input_tokens` is not the size of the whole prompt. It counts just the uncached tokens, the ones charged at full cost. Tokens that came from the prompt cache are reported in a field of their own, `cache_read_input_tokens`, and cost less; that price differs by model. The guide is showing up there. In TypeScript:

```typescript
console.log(response.usage.input_tokens);            // uncached, full cost
console.log(response.usage.cache_read_input_tokens); // served from cache
```

A third field, `cache_creation_input_tokens`, counts tokens written to the cache, so the graph should track all three.